**Decision Guide: Choosing a Claude Science Database Skill**

Claude Science, Anthropic's research app, includes pre-built Python skills through which Claude can query scientific databases when they are enabled. The question being asked points to the skill.

**If the question is about a gene, variant, or sequence**

- To look up a gene by symbol or ID, choose `gene-database` (NCBI Gene / Datasets), which covers RefSeqs, GO terms, genomic location, associated phenotypes, and batch retrieval.
- To resolve identifiers across databases, or to get aggregated annotation for a gene, variant, compound, or disease in one call, choose `biothings-database` (BioThings.io: MyGene, MyVariant, MyChem, MyDisease).
- With an accession in hand and a need for raw sequence data, choose `ena-database`. It retrieves FASTQ reads, assemblies, and sample metadata from the European Nucleotide Archive.
- To learn what a gene is associated with across 170+ functional genomics resources at once, choose `harmonizome-database` (Harmonizome).

**If the question is about expression**

- `cellxgene-census` suits filtering by cell type, tissue, or disease among 125M+ cells in CZ CELLxGENE Census, with expression matrices pulled straight into scanpy or PyTorch.
- `immgen-database` (ImmGen) suits a check of one gene across mouse immune cell populations.
- `allen-brain-database` (Allen Brain Atlas) suits gene expression, connectivity, or spatial transcriptomics across mouse and human brain regions.

**If the question is about cancer**

- Somatic mutations, the Cancer Gene Census, mutational signatures, and fusion events are searched in COSMIC with `cosmic-database`. This skill requires institutional authentication.
- DICOM imaging series for radiomics or model training come from the public cancer imaging collections of The Cancer Imaging Archive through `tcia-database`.